**Costing and revisions on an M3 plant**

Operation times stay uncosted until the plant says what unit its work centers use for setup and run time. Costs are read first from the last purchase price on purchase order lines and next from a supplied cost, since the plugin cannot get standard cost from M3. Revision is never a field there, which leaves the item-ID suffix or the drawing. Example profile lines:

```markdown
- **Cost fields:** standard cost - not available from M3 (on the gaps list) -
  last purchase price from purchase order lines
- **Operation time unit:** minutes - confirmed 2026-11-06
```

These rules for Infor M3 come from `erp-scope.md` in Claude for Manufacturing.